# How to put your organization's models in the Claude Code `/model` picker

The `/model` picker normally shows Claude Code's built-in lineup. The `modelPicker` setting, available in v2.1.242 or later, lets you list your own rows in your own order and under your own names.

**1. Write the rows.** `modelPicker` is an object with an `options` array. Every row needs `model` and may add `label`, `description` and `behavesAs`. This `managed-settings.json` appends two Amazon Bedrock deployments to the built-in lineup:

```json
{
  "modelPicker": {
    "options": [
      { "model": "us.anthropic.claude-opus-4-8", "label": "Opus (production)" },
      {
        "model": "us.anthropic.claude-sonnet-4-6",
        "label": "Sonnet (production)",
        "description": "Day-to-day work"
      }
    ]
  }
}
```

**2. Check each `model` value.** Claude Code uses it exactly as written, and whatever works with `--model` works here: aliases such as `opus`, Anthropic model IDs, and provider-format IDs for Amazon Bedrock, Google Cloud's Agent Platform, Microsoft Foundry or an LLM gateway.

**3. Decide on display text.** A row with no `label` takes the built-in name when Claude Code knows the model, and the model ID when it doesn't. A row with no `description` gets a generic second line. Labels affect the display only; the model that runs stays the same.

**4. Choose between adding and replacing.** The optional Boolean `replaceBuiltInOptions` defaults to `false`, which places your rows after the built-in lineup and skips any listed model the lineup already covers. Setting it to `true` leaves only your rows, **Default**, and a row for the model the session is currently using. In that mode Claude Code hides the built-in lineup, the rows it adds for `availableModels` entries, models found by gateway discovery, and `ANTHROPIC_CUSTOM_MODEL_OPTION`.